**Q: When I move a Claude Code hook from a script to a prompt, I assume it's worth keeping the old script around somewhere and not just reproducing the same checks. Is that the recommended practice?**

It is. Both points match the tips in the plugin-dev toolkit's hook migration guide. The guide says to archive old scripts in case you need to reference their logic later. It also says to look for improvements, treating the move from a command hook (script-based) to a prompt hook (LLM-evaluated natural language criteria) as an opportunity to enhance validation. A third tip concerns documentation: explain in the plugin's README why the prompt hook is better than the command hook it replaced.